Apprentice electricians use a command-line troubleshooting coach, and their instructor wants them to see how Claude worked through a fault as well as its conclusion.

Summarized thinking in the Claude API does this. With the Anthropic Python SDK, ask for adaptive thinking with `"display": "summarized"`, then print `event.delta.thinking` whenever a `content_block_delta` event (an incremental piece of content) has the delta type `thinking_delta`:

```python
with client.messages.stream(
    model="claude-opus-5-6",
    max_tokens=64000,
    thinking={"type": "adaptive", "display": "summarized"},
    messages=[{"role": "user", "content": "Why does this breaker keep tripping? ..."}]
) as stream:
    for event in stream:
        if event.type == "content_block_delta":
            if event.delta.type == "thinking_delta":
                print(event.delta.thinking, end="", flush=True)
            elif event.delta.type == "text_delta":
                print(event.delta.text, end="", flush=True)
```

The `display` opt-in is needed because Claude Opus 5.6 returns empty thinking text by default. Timing also matters for the interface: on Claude Opus 5.6 and Claude Sonnet 5.6 a summary arrives only when its thinking block finishes, so it does not trickle out while the model is still reasoning.